It is late on a Friday, and the Zoom notifications that feed Mei's event-ticketing startup are misbehaving. She is tempted to start tracing through her handler line by line.

The `setup-zoom-webhooks` skill, a Zoom webhook reference in the partner-built Zoom plugin for Claude from Anthropic's anthropics/knowledge-work-plugins repository, offers two troubleshooting files. `RUNBOOK.md` holds 5-minute preflight checks meant to be run before deep debugging, so it is Mei's first stop. The second file, `troubleshooting/common-issues.md`, covers signature verification, retries and URL validation. If the preflight checks pass and her handler still rejects requests as having an invalid signature, or if the trouble involves retries or validating the webhook URL, the common-issues file is the one that addresses those topics.